**Describing a process and getting it built**

Someone who wants a hiring pipeline, a roadmap or a set of OKRs set up in a Fibery workspace can describe the process to Claude and have it built. For this to work, Claude needs a connection to that workspace and instruction on how building in Fibery is done. Both come from the Fibery plugin, found in the Claude marketplace at claude.com/marketplace/plugins/fibery-connector.